**Releasing Zoom Video SDK resources at shutdown**

Resource cleanup was handled correctly in all of the Zoom Video SDK Windows samples, the Zoom plugin's review found, with each doing it in a form or window closing handler. The WinForms sample did this in `OnFormClosing` and the WPF sample in `OnClosed`. For the order of calls as the app closes, the plugin's production checklist says to call `LeaveSession` first and `Cleanup` after it.